**`CreateJsonFormat<T>` and `CreateBetaJsonFormat<T>` schema reuse**

`CreateJsonFormat<T>` and `CreateBetaJsonFormat<T>` are structured output helpers in the Anthropic C# SDK. Version 13.19.0 (2026-12-09) changed them to infer the schema of the type `T` once. Later calls return that same `Schema` object, which is read-only. The change was a performance improvement that reduced the memory allocated for each structured output call.